**Our routings are in minutes and our actuals are in hours. I assume the data-consolidate skill in Claude for Manufacturing can't compare them when it looks for hours posted from standard?**

It can. The first test of the backflush check, which looks for hours posted from the standard rather than measured, divides actual run hours by quantity completed. It then puts that figure and the routing's run standard (the run time per unit) in the same unit. If the two are within 1% of each other, the actuals row is marked `probable_standard`. The common unit exists for this comparison only. The consolidated dataset still holds each value as the originating system wrote it, and where routing and actuals carry different units for the same part and operation, both rows are flagged with both units named.